**Q: My lead asked me to "champion" Claude Code. That means I'm the internal support desk for it now, right?**

No. In the Claude Code champion kit from the Claude Help Center, the champion is a multiplier for the team, building on work you already do. The role is explicitly neither a help desk nor an added support responsibility.

It comes down to three behaviors that reinforce one another:

1. **Share what you discover** while using Claude Code in your own work.
2. **Be the person people ask** when they want to know how you did something.
3. **Grow the circle** of active users.

Most of this fits inside your normal work. What changes is a little extra intention about where you post discoveries and how far your answers travel. It is worth agreeing on these expectations with your lead.